The status of fast mode, Claude Platform's higher output speed, is set model by model. It is available for Claude Fable 5.2 (`claude-fable-5-2`), Claude Mythos 5.2 (`claude-mythos-5-2`) and Claude Opus 5.5 (`claude-opus-5-5`). Claude Opus 5.6 (`claude-opus-5-6`) has it on Claude Models on Google Cloud (Anthropic managed) and Claude Models on Google Cloud (Google managed). Claude Opus 5 (`claude-opus-5`) has it in research preview.